Two prompt-level changes lowered Claude API costs in Anthropic's tests while speeding things up and preserving quality. One yielded 14% savings on each of the two model upgrades tested, cut the number of tool rounds, and improved quality in one case; that was auditing prompts against the current model. The other reduced output tokens by 39%, for a bill about 13% smaller, and consisted of asking for shorter answers.